Statements from counterparties and custodians are written outside the firm, so any of them might contain instructions planted to manipulate an agent that reads them. Keeping such a payload away from a shell, from write tools and from the firm's own systems is the stated aim of the tiered design in the GL Reconciler managed-agent template, which Anthropic keeps in the GitHub repository anthropics/financial-services.